Error handling for `POST /v1/organizations/workspaces/{workspace_id}/archive` on the Claude API has to allow for the API's general HTTP errors as well as the codes listed for this call. When the beta Archive Workspace endpoint answers with status 403, check the `error.details.error_code` field of the body; the code listed for that status is `sandbox_egress_restricted`.